Every so often, Mei's Claude Code request to Google Cloud's Agent Platform gets no answer at all, and she sits for five minutes before anything retries. As a data analyst on deadline, she would like the second attempt sooner.

The first-byte deadline, Claude Code's timer for missing response headers, doesn't run on Google Cloud's Agent Platform. Where it doesn't run, `API_TIMEOUT_MS` fits: a positive value under `300000` retries an unanswered request in less than 5 minutes.

```bash
export API_TIMEOUT_MS=120000
```

The variable limits the wait for response headers. It doesn't limit how long a response streams after them, so a long streamed answer isn't cut at two minutes.

Mei shouldn't go too low. `API_TIMEOUT_MS` has to stay above the longest wait for headers, and the longest non-streaming request, that she expects. A request that needs longer times out again on each retry.